# Worked example: client projects in Cowork on a third-party deployment

A design agency runs Claude Desktop as a third-party (3P) deployment and keeps one Cowork project per client. Its administrator reads the notes for v18.57950.1 (2026-12-08) with four goals.

**See what each client's project costs.** The release added `usageTags` (beta), tags that people fill in on Cowork projects. The administrator sets up a client tag. The agency's telemetry collector then receives each project's tags along with its usage.

**Let staff hand over a large request in one place.** The key `projectCoordinatorEnabled` was added off by default, so the administrator sets it to `true`. Each project gets a main chat. An account manager asks there for what she needs, and Claude starts threads that work at the same time and reports back. Had the key stayed off, main chats left from 18.57950.0 would have been readable but closed to new messages.

**Keep interactive pages available.** Live artifacts are interactive pages that Claude saves on people's computers. The new `liveArtifactsEnabled` key leaves them on when unset, so the administrator does nothing. A value of `false` would turn them off, and existing ones would show only as a saved picture.

**Explain an incomplete overnight report.** A scheduled Cowork task asked for permission at 01:00, and nobody replied. Under the behavior introduced in this release, the request was declined at 03:00, after two hours. Claude finished without that step and without the later steps that needed approval. An earlier version would have waited for the answer.